# Memo: Does Our LLM Gateway Cover Logging for Claude Desktop on 3P?

**Question.** We are choosing a provider for Claude Desktop on 3P, the desktop app that routes inference through a third party. If we use our own LLM gateway, can its logs serve as our whole record?

**Where this fits.** Provider choice is one of the four decisions with the most effect on a pilot. The others are how configuration reaches devices, how users authenticate to the provider, and what users can import (open import, or `allowedOrganizationUuids` set to our organization's ID, which needs Claude Desktop 2.26454.0 or later). A gateway competes with Amazon Bedrock, Google Cloud's Agent Platform, and Microsoft Foundry. The criteria are current cloud agreements and identity setup, who processes conversation data, native web search, data residency options, and public sector needs.

**Answer.** No. Model requests and responses pass through a gateway, but session events recorded on the device, such as permission decisions, do not.

**What else is available.** The app can export OpenTelemetry data to our own collector, covering many capabilities of the Compliance API and Analytics API.

| Data | In the export? |
|---|---|
| Metadata, including user identity and connected folder paths | Yes, by default |
| Text quoted from a skill | Possible in a scan summary when skill scanning is on |
| Prompt and tool content | Only if we opt in, and only our collector receives it |
| Shell commands Claude runs | After adding `toolDetails` to `otlpContentCapture`; long ones are shortened |

**Action.** Decide what to capture before rollout begins.